# Worked example: reading a marketplace validation report

An administrator at a Claude Enterprise organization zips a plugin marketplace by hand and uploads it to Validate Plugin Marketplace Archive in the Plugins API, to learn whether it would synchronize into claude.ai. The report comes back as follows, with message text shortened:

```json
{
  "type": "plugin_marketplace_validation_report",
  "valid": false,
  "total_plugin_count": 3,
  "manifest_error": null,
  "manifest_error_code": null,
  "plugin_errors": [
    {"name": "release-notes", "error": "...",
     "error_code": "marketplace_sync_plugin_missing_manifest"}
  ],
  "plugin_warnings": [
    {"name": "style-check", "warnings": [
      {"error_code": "marketplace_sync_zipball_symlink_dangling", "message": "..."}
    ]}
  ],
  "commit_sha": null,
  "ref": null
}
```

Start with `manifest_error`. It would be set if nothing could be validated, meaning the archive was unreadable or `marketplace.json` was missing, malformed or over a limit. Here it is null, so its stable identifier `manifest_error_code` is null too.

The `total_plugin_count` of 3 is the number of plugins `marketplace.json` declares. An unreadable manifest would have given 0.

Both plugin lists are keyed by the names in `marketplace.json`. The entry in `plugin_errors` means a synchronization would skip `release-notes` entirely, and that explains `valid: false`, because `valid` requires a well-formed manifest and no skipped plugins. The `plugin_warnings` entry for `style-check` has no effect on the verdict. Once `release-notes` is fixed, the report can be valid with that warning still present.

The last two fields describe provenance. An upload always has a null `ref`. This archive's comment records no commit, so `commit_sha` is null as well. Had the file been a Git host's download with a commit in its comment, that SHA would appear, unverified.